**Looking at a self-hosted session outside the terminal**

Besides chatting from a terminal, you can open a session of self-hosted Claude Managed Agents in the console on your server. An agent running the Docker Compose setup for someone leaves this step out unless asked. Starting with the console setup, Compose commands name two files, `docker-compose.yml` and `docker-compose.oidc.yml`, joined by a colon. If the shell forgets variables between commands, every `docker compose` call gets them through a `COMPOSE_FILE` prefix:

```bash
COMPOSE_FILE=docker-compose.yml:docker-compose.oidc.yml docker compose up --build -d
```